**Base URL for Zoom Workforce Management calls?**

Use `https://api.zoom.us/v2`. That is the base URL given by the Workforce Management reference in the Zoom plugin from Anthropic's knowledge-work-plugins repository. Every endpoint that the reference lists has a path starting with `/workforce-management/`, so a full request URL is the base URL followed by that path. Listing forecasts, for example, combines the two like this:

```
GET https://api.zoom.us/v2/workforce-management/forecasts
```

The same pattern holds for the imports, organizational groups, reports and schedules endpoints in that reference: one shared base URL, and a path under the `/workforce-management/` prefix.